Three different needs drive the Agent Skills ecosystem as Anthropic describes it. Everyone needs core handling of documents, spreadsheets and presentations, which is covered by foundational skills, visible in Anthropic's public repository. Companies including K-Dense, Browserbase and Notion want agents to be able to use their services, so they build partner skills. Organizations want to capture their own workflows, compliance requirements and institutional knowledge, and the proprietary skills they write for that purpose are what Anthropic calls enterprise skills.